A volunteer developer is drafting a welcome flow for Anthropic's small-business plugin for Claude. She has a favourite bookkeeping product and would like to suggest it to new owners during setup. She assumes that any rule against steering people toward vendors covers only the skills themselves.

It covers her flow too. The file `shared/connector-neutrality.md` in the anthropics/knowledge-work-plugins repository sets its scope as "every skill, command, reference file, and onboarding flow." Connectors are the plugin's links to outside tools such as ledgers and mailboxes, and the file describes neutrality among them as Anthropic's positioning for the plugin, "not a house preference." The owner's tool set decides what gets called, and the plugin never decides which vendor an owner should have. Her welcome flow therefore works from whatever the owner already uses and leaves her favourite product out of the advice.